When a video needs a punchy, attention-grabbing hook, QuickDesign's subtitle command can show one word at a time in the center of the frame, in yellow black-weight Bebas Neue at size 110 with a 4 px black outline and a red highlight. This is the `reels-pop` preset of `quickdesign video subtitle`. Music and lyric videos have their own centered option, three words per line in bold white Montserrat at size 80 with yellow highlighting, named `karaoke`.

```bash
quickdesign video subtitle ./final.mp4 --style reels-pop -o ./final-subbed.mp4 --wait
```